**Can admins tweak a Terraform-managed Claude Tag channel by hand for quick fixes?**

I assumed Terraform sets the starting values and then leaves later edits alone.

**Answer:** It doesn't leave them alone. A Claude Tag resource in Anthropic's Terraform provider declares the complete settings of one Slack channel or workspace, and Terraform reverts manual edits: the next `terraform apply` undoes most changes made outside Terraform. A fix that should last belongs in the resource's `settings`, where it gets reviewed with the rest of your configuration.

To head off manual edits rather than overwrite them later, use Claude Tag read-only mode, which stops most of them before they happen. Both behaviors cover most edits, not all of them. The Claude Tag API is in beta and available to Claude Enterprise organizations only.